**Q: Since `"between_tools"` on Claude Sonnet 5.5 still returns thinking blocks, I can control how they look with `display`, right?**

That combination doesn't work. You're right about the blocks: with `"between_tools"`, Claude Sonnet 5.5 skips thinking before it responds, and the notes it writes between tool calls, called progress updates, arrive as `thinking` blocks with summary text. The setting still accepts no companion fields, though. Like `"disabled"`, it has to be sent as `type` alone, and adding `display` makes the Claude API return a 400 `invalid_request_error` ending in "Extra inputs are not permitted".

Send this, at `high` effort or lower:

```json
"thinking": {"type": "between_tools"}
```

`budget_tokens` and `block_binding` are rejected the same way. When the blocks come back, return them unchanged with the rest of the turn.